**Can Claude rename or delete a popup I already built in Poptin?**

With the "Email Marketing & Pop Ups - Poptin" plugin from the Claude marketplace, both actions are covered. Its `manage-poptin-popups` skill inspects and manages existing Poptin popups and embedded forms. The management actions it names include rename, pause, resume, domain changes and deletion. The skill's description frames these as operations on popups and forms that already exist. It has a second use as well: explaining the current limits on popup creation and design. If you want to know what those limits are, `manage-poptin-popups` is the skill intended to explain them.